**The step left after the registration command**

A Conditional Access policy against device-code phishing remains a separate job even when the Entra app was created by script. After the command runs, the app exists, its permissions are approved organization-wide, and the admin has both the tenant ID and client ID printed for use. Blocking the device-code flow for All resources in the tenant is not part of that work. This applies to **Create the Microsoft Entra app with a command**, the one-command setup for the local Microsoft 365 connector in Claude Desktop on 3P.